Section 9.3, Populations for Analyses, of the clinical trial protocol template in the anthropics/healthcare clinical-trial-protocol skill asks investigators to clearly identify and describe the analysis datasets and which participants each one includes. As a guide, it lists the Intention-to-Treat, Modified Intention-to-Treat, Safety and Per-Protocol Analysis Datasets, plus other datasets that may be used for sensitivity analyses. A protocol may use any or all of these and is not limited to them.